# Status pairs that are easy to confuse in EFS storage

The Claude Console gives each customer-owned bucket for Enterprise Frontier Safeguards (EFS, in beta) a status. The labels apply to Amazon S3 and Google Cloud Storage, and the Admin API `status.type` values below apply to Amazon S3.

**Needs setup and Ready.** The difference is the **Test setup** step. **Needs setup** means it hasn't passed, and the API says `pending_configuration`: registered, not yet activated. **Ready** means it passed and no workspace uses the bucket, and the API says `available`.

**Ready and Active.** A **Ready** bucket has no workspace. An **Active** bucket, `active` in the API, has at least one workspace set to use it.

**Ready and Draining.** Neither has a workspace at present, but a **Draining** bucket (`draining`) had one earlier. That history brings an obligation: keep the bucket, and keep Anthropic's access to it.

**Draining and Failed last check.** A failed daily check doesn't move a **Draining** bucket to **Failed last check**, so the label alone hides the failure. Anthropic usually sends an email about it, and on Amazon S3 the `draining` status includes `healthy` (whether the latest check passed) and `last_checked_at` (when it ran).

**Draining and Deleting.** **Deleting** marks a storage destination whose delete Anthropic is finishing, and it can't be used. The API has no separate type for it: the bucket is `draining` with `removal_started` set to `true`.